# Decision Guide: Which Version of Clio Does a Statement Describe?

Clio is Anthropic's system for analyzing how its AI products are used. Anthropic runs it for research and aggregate usage analysis, and it uses a different version to improve its safety systems. A claim that is accurate for one may be wrong for the other, so identify the purpose of the run first.

**If the run is for research or for analyzing aggregate product usage:**

- Anthropic employees get no access through Clio to raw user conversations or to customer-specific data.
- Insights cover only broad patterns in aggregate. No particular person's or customer's behavior is ever analyzed.

**If the run is safety-focused:**

- The system is a different version of Clio, used to improve Anthropic's safety systems.
- Its results can be linked back to individual accounts.
- Strict access controls restrict viewing of those results to a small number of authorized staff.

**Matching common statements to the right version**

| Statement | Applies to |
|---|---|
| "It never analyzes a specific customer's behavior." | Research and aggregate-usage Clio |
| "Employees have no access to raw conversations through it." | Research and aggregate-usage Clio |
| "Results can be traced to an account." | Safety-focused Clio |
| "Only a small number of authorized staff can view the results." | Safety-focused Clio |

**If you need more depth on either version:** Anthropic's Clio research paper covers the system's architecture and its privacy evaluations in detail. The same paper describes the separate version that Anthropic uses for improving its safety systems.